"Compliance Access Key" names a subset of Enterprise Admin API keys: those whose scopes are all Compliance API scopes. Such a key begins with `sk-ant-api01-` and holds whatever scopes its creator selected at creation, for example `read:compliance_activities`. The other key type that works with the Claude Compliance API is the Console Admin API key, which begins with `sk-ant-admin01-`. Its scopes depend on when it was created, not on a selection.